**Why clearing a launch is treated as a legal act**

After a product ships, the company is committed to the legal posture that its launch review documented. On that reasoning, a clearance counts as a legal act, and a user whose role is Non-lawyer has to confirm attorney review before receiving a "Clear to ship" or "Ship with conditions" call. The reasoning and the gate it supports are written into the launch-review skill of the product-legal plugin, published in Anthropic's claude-for-legal repository.